Click-to-follow-up is a shortcut for custom visuals, the inline charts and diagrams Claude generates in beta on web and desktop. In Claude chat, clicking inside a visual sends a follow-up prompt to Claude, for example "drill into Q3." The shortcut isn't available in Cowork yet. In a Cowork session the user can still ask follow-up questions about a visual, but has to type them.